At a company that makes a fitness-coaching chatbot, a QA tester has been asked to act as a gym chain agreeing to pay for its own Claude usage. The OAuth app isn't live yet, and the tester wants to know what access the rehearsal takes.

In Linked billing, in beta on the Claude API, this person is the test user, who approves the app on behalf of the test customer, a second Claude organization owned by the developer. Two requirements apply. First, the tester must hold the Admin or Billing role in the test customer's organization. Second, until the app is live, only people on its **Test users** list can link it, so the developer adds the tester's Claude email address to that list. Holding the role doesn't replace being on the list.